**Quick check: the Rust plugin for Claude Code runs on the same engine that VS Code uses for Rust, correct?**

Correct. The Rust Analyzer LSP plugin for Claude Code is built on rust-analyzer, the official Rust language server, and its marketplace listing says this is the same engine used by VS Code, Vim, Emacs and other major editors. A developer who has relied on rust-analyzer in one of those editors is working with that same engine when using the plugin in Claude Code for go-to-definition, find-all-references, code completion and diagnostics.